The "[Retiring] Intuit QuickBooks" plugin in the Claude marketplace lists six skills under "What's included". They are analyze-payroll-cost, business-health-check, chase-overdue-invoices, email-to-estimate-invoice, industry-benchmark and lending. The plugin's connector is retiring, with removal from the directory on Dec 22, 2026 and an end to service in January 2027.